**Approving a skill's tools ahead of time in the Claude Agent SDK**

To grant tool approval in advance for a project or personal skill, a Claude Agent SDK developer has two places to do it. One is the skill's own YAML frontmatter, through `allowed-tools`. The other is the query configuration, through `allowedTools` in TypeScript or `allowed_tools` in Python. A skill synced from claude.ai is a separate case, governed by frontmatter rules of its own. When neither method has any effect, the organization's managed settings may be the cause: Claude Code disregards both if those settings include `allowManagedPermissionRulesOnly`.